**Checking and deduplicating messages that aren't events**

Tomás maintains the receiver that feeds repository events from an MCP server to a code review agent. He wrote a separate, unauthenticated path for the server's status messages, and he hashes their bodies to catch repeats.

The MCP Events extension (SEP-3415, 2026-10-05) makes both workarounds unnecessary. These messages are control envelopes, webhook bodies with a top-level `type` of `gap`, `terminated` or `verification`. They are signed and carry the same headers as event deliveries: the Standard Webhooks headers (`webhook-id`, `webhook-timestamp`, `webhook-signature`) and `X-MCP-Subscription-Id`, which holds the subscription `id`. A receiver must verify the signature before it processes any delivery.

For repeats, Tomás can use `webhook-id`. On a control envelope it is a per-message identifier of the form `msg_<type>_<random>`, and a retry keeps the same value, so storing the identifiers already seen discards retries.